# Troubleshooting: null or missing fields on `claude_file_uploaded`

In the Claude Compliance API activity feed (`GET /v1/compliance/activities`), a `claude_file_uploaded` record often lacks some optional fields. Each gap has its own meaning.

## `claude_chat_id` is null

**Cause:** The chat ID is recorded only if it was known when the file was uploaded. The upload-then-attach flow leaves it null.

**What to do:** Take the record's `claude_file_id` and call `GET /v1/compliance/apps/chats/files/{claude_file_id}` to find the chats the file was later attached to.

## `inference_hooks_not_checked_reason` is missing

**Cause:** This field explains why a file was stored with no verdict from the Inference hooks endpoint, using `"circuit_breaker_tripped"`, `"failed_open"` or `"unspecified"`. It is absent when the file was checked. It is absent in four other cases too:

- in shadow mode
- when the Inference hooks rollout percentage left the file out
- where no check applies to the upload
- on records from before the field existed

**What to do:** Do not count the file as checked on this evidence. A missing reason does not prove that a check ran.

## `purview_sensitivity_labels` is null or missing

**Cause:** This field holds the Microsoft Purview sensitivity labels that the file had at upload, as one of the variants Found, NotApplicable, Unreadable or NotChecked. Null or absent means that no answer was recorded. One possible reason is that Anthropic had not enabled the field for the organization when the file was uploaded.

**What to do:** Store the upload as having no recorded answer. Avoid concluding that the field was switched off, because an absent value does not show that.